**Checking network settings before sending a request**

Amara is preparing a laptop for a new hire. She has set the proxy and certificate variables for Claude Code, and her usual test is to ask a throwaway question and see whether it fails. She would rather see directly what loaded.

Claude Code's debug logging lets her confirm that the configuration loaded before any request is sent:

```bash
claude --debug
```

The output doesn't appear in the terminal. Claude Code writes it to `~/.claude/debug/<session-id>.txt`. If Amara wants the log in a place she picks, she sets the path with `--debug-file <path>`.

In the file, she looks for the lines confirming that each certificate or key file loaded. A file that Claude Code couldn't read produces a `Failed to read` or `Failed to load` line with the reason.